**All causes of `"deny"` on a Claude Managed Agents tool event?**

A top-level `evaluated_permission: "deny"` can arise in three ways, and the `evaluation` object separates them.

1. Under the `auto` policy, where the server evaluates each call, the server rated the call high-risk. The nested `evaluation.evaluated_permission` is `{"type": "deny", "reason_code": "high_risk"}`.
2. Also under `auto`, the server reached no determination and did not hold the call for approval, for example because the organization is out of credits or at a spend limit. The nested object is `{"type": "deny", "reason_code": "indeterminate"}`.
3. The agent named a tool that isn't enabled in the session. The server denies it without evaluating any policy, so the event has no `evaluation` object.

Check for a missing `evaluation` first, then branch on `reason_code`.